**Self-hosted sandbox: simultaneous `bash` calls**

A self-hosted sandbox in a Claude Managed Agents session with async tools (beta) can have several `bash` calls open at the same time. The worker determines which shell runs each of them. More generally, async tools let calls run concurrently, and that includes calls that change the same files. Overlap is possible but never promised: the API gives no guarantee that any two calls overlap.